# Decision Guide: Picking a Claude Model for Long Batch Generation

Suppose a nightly job turns text and screenshots into written reports through the Message Batches API. It runs on Claude Fable 5, which takes text and images as input, returns text, and has a 1M-token context window. Two questions settle the model choice.

**Does any single report exceed 128K tokens?**

Claude Fable 5's maximum output on the synchronous Messages API is 128K tokens. A beta header, `output-300k-2026-03-24`, raises the ceiling to 300k, but only on the Message Batches API and only for these models: Claude Opus 5.5, Opus 5, Sonnet 5.5, Sonnet 5, Haiku 5.5, Opus 4.8, Opus 4.7, Opus 4.6 and Sonnet 4.6. Claude Fable 5 is missing from that list, as are Opus 5.6 and Sonnet 5.6. A 250k-token report therefore calls for a listed model or for splitting the work into several requests.

**If reports fit in 128K, what does the budget allow?**

| Model | Base input / output per million tokens | Thinking | Knowledge cutoff |
| :-- | :-- | :-- | :-- |
| Claude Fable 5 | $10 / $50 | Adaptive, always on | Jan 2026 |
| Claude Opus 5.6 | $4 / $20 | Adaptive, always on | Oct 2026 |
| Claude Sonnet 5.6 | $2 / $10 | Adaptive, always on | Oct 2026 |
| Claude Haiku 5.5 | From $0.10 / $0.50 | Adaptive | Jun 2026 |

Batch requests are 50% off, which brings Claude Fable 5 to $5 input and $25 output. All four models offer a 1M context and 128K max output. Opus 5.6, Sonnet 5.6 and Haiku 5.5 default to `medium` effort. Among these four, Haiku 5.5 alone supports the 300k beta.